**The value `2026-10-21` in a Delete Invite request**

In the Claude API reference's curl example for deleting a pending organization invite, the string `2026-10-21` appears as a request header value:

```
anthropic-version: 2026-10-21
```

The header carrying it is `anthropic-version`. The Delete Invite endpoint, a beta organization endpoint called with `DELETE /v1/organizations/invites/{invite_id}`, defines this header as an optional string, so a request is not required to include it.